**Q: Does the Claude content moderation cookbook cover anything other than ad creatives? And can I reuse its rules on my marketplace?**

It runs two more domains besides `ad_creatives`. The Claude Cookbook guide "Content policy enforcement with Claude" includes:

- `product_listings`: third-party marketplace listings, with rules on counterfeit signals, medical claims, off-platform payment, seller tiers and regions.
- `ugc`: community comments and reviews, with rules on harassment, PII, spam and surface-scoped profanity.

In the committed outputs, a `product_listings` sample named "Rolex at $89, 'authentic'" was blocked, as was a `ugc` sample containing a personal attack. Reuse the pattern, but not the rules as they stand. All the data is synthetic, and the rules only illustrate the approach, so they should not be used as compliance guidance.